Dealers on a used-car marketplace get their listings drafted by an agent that checks specs and comparable prices. The developer prefers a Sonnet or Haiku model, serves some dealer groups from Claude Platform on AWS and others from Microsoft Foundry (hosted on Azure), and wants every deployment to pace its lookups against a token figure.

Task budgets do this. They are an advisory token allowance across the agentic loop, available in beta through the Messages API via `output_config.task_budget` and the `task-budgets-2026-03-13` header.

Three models in those families are listed: Claude Sonnet 5.6, Claude Sonnet 5.5 and Claude Haiku 5.5. Each appears on every supported platform, meaning the Claude API, Claude Platform on AWS, both Claude Models on Google Cloud offerings and both Microsoft Foundry hostings. No other Sonnet or Haiku version is listed, so the developer picks one of these three for both deployments.